`tres-asc845-swap-reprice-skill` is a skill in the TRES Finance plugin for Claude Code that reprices the inflow legs of swaps under ASC 845 (Nonmonetary Transactions), with the goal of making a swaps/trade clearing account net to zero. It works in three steps: it queries subtransactions via MCP (Model Context Protocol), runs Python scripts bundled with the skill to preview the changes and plan the mutations, and then applies `setManualFiatValue` once the user has confirmed.